A connector's "Always allow" choice in Claude for Outlook cannot be cleared by any setting in the add-in. It goes away when the add-in's data on the device is deleted, for instance when the user or an administrator clears the Office add-in cache on Windows. A saved permission mode is removed along with it. The deletion reaches further than Outlook: chat history, memory notes, uploaded skills, connector registrations, and settings are lost for every Claude for M365 add-in that uses the same storage.